Once a Claude Managed Agents session is running, the `system` field of its agent is fixed until the session ends. A developer who needs to give the agent a fresh system instruction midway, one covering the current turn and every turn afterward, sends a `system.message` event. It is the Managed Agents counterpart of appending a `role: "system"` entry to `messages` in the Messages API, and like that mechanism it works only with select Claude models.